Anthropic's "Building Effective AI Agents" guide recommends starting with single agents or sequential workflows when control requirements are high, as in regulatory compliance, financial transactions and safety-critical operations. Its reasoning is that explaining exactly why a system made a decision to auditors, regulators or executives calls for predictable, traceable behavior. The guide notes that a single agent handling loan approvals with clear decision criteria is far easier to audit than a multi-agent system in which three different AI models collaborated on the recommendation.